MCP connector and MCP client guide answer two different needs for teams working with Model Context Protocol (MCP). The MCP connector is what Claude Platform offers for connecting to MCP servers. Building one's own MCP client is a separate task, and the Model Context Protocol's own guide covers it at https://modelcontextprotocol.io/docs/develop/build-client.